Some teams get only a fraction of the value from Claude, and Miro's Kate Hostetler traces this to four things they leave unused: shared skills, projects, scheduled tasks and artifacts. Without those, she told Anthropic in an interview about Claude Cowork, the tool serves as a personal chatbot and is never really fitted to the team. Hostetler, a Senior Product Marketing Manager, placed this lack of customization at the opposite extreme from piling on too many skills and automations.